Going through the whole Helm or Docker Compose setup, start to end and as another install of an existing tunnel, is how you bring a new certificate option to a Claude Enterprise MCP tunnel. During setup, you use the new option and any replica count (`gateway.replicaCount` on Helm) picked to keep all installs at three pods and hosts or fewer. The result is the second install, which replaces the first.